Check settings is the second stage in the recommended Claude Enterprise rollout of unified Claude, the experience that merges chat and Cowork. Admins review six areas: network egress, connectors, sharing, remote control, approvals and Efficient mode. They also confirm that two settings are on, namely Chat and "Cloud code execution and file creation". The stage is listed after the security review and before the pilot.